`cache_control`, the prompt caching property, may be set on the wait tool (`wait_20261101`) or left off, the same as on any tool in a Claude Messages API request. The other optional tool properties are all refused there: `strict`, `defer_loading`, `allowed_callers`, `eager_input_streaming` and the like each produce a 400 error. The wait tool is what Claude calls to pause for slow results under async tools, on Claude Opus 4.8 and newer models. Besides `type` and `name`, its entry has one optional setting of its own, `max_wait_seconds`.